**A calculator call that should follow some thought**

A tutoring app wants Claude to reason about a word problem and then call its calculator tool. Forcing the call defeats the first half of that goal in the Claude API. Under adaptive thinking, `any` or `tool` yields a response that opens with the call and has no thinking block, and a model without support for forced tool use rejects the request every time. The workable approach is to describe in the prompt when to use the calculator and set `tool_choice` to `auto`.